**Q: As a partner reviewing an associate's timeline built with `/chronology`, how can I tell where each event came from?**

Anthropic's litigation-legal `/chronology` skill attributes every entry. For events extracted from retrieved documents, the Sources column records the file path, Bates number, MCP connector or declared document-storage location. An event or date that can't be traced to a retrieved document gets an inline tag instead:

- `[web search — verify]` for something like a public-record event found through a web search
- `[model knowledge — verify]` for a fact recalled from model training data
- `[user provided]` where the user stated the fact during the session

Reading the column and the tags together separates document-backed entries from everything else.